The "Request more" button appears in the message box for a Claude Enterprise user who has reached their own monthly spend limit or used up every pooled group budget available to them. Pooled budgets are shared monthly amounts, in beta. Until then, nothing changes for the user. If the pool is what ran out, the accompanying message says their team's shared budget has run out. Requests show up under Review requests, and users never see the group's name or the pooled budget amount.